A chief investment officer weighing a Claude rollout for her portfolio and deal teams asks a blunt question: what would be different about how these people spend their day?

Anthropic's guide "The AI Investment Firm" gives its answer in the outcome line of the chapter on portfolio management and deals, and it has two parts. Portfolio managers and deal partners spend the first hour of the day on the top-ranked positions and companies in the morning brief, the one-page overnight summary of market updates ranked by position size and move. Claude, meanwhile, answers scenario questions in the analyst's model, the Excel workbook where it changes drivers and lists the cells affected. This outcome is Anthropic's own description, and she can use those two changes as the picture to present to her teams.